Ask Aya, the Claude-based support tool of the National Domestic Workers Alliance (NDWA), had privacy as its first design constraint. Laura Liibbe, NDWA's senior director of product, listed four measures. NDWA has a zero data retention policy with Anthropic. It deletes user conversation data after seven days. It practices data minimization, meaning it does not collect information it does not need, such as legal status. It also built admin role limitations into the foundation of the platform.